**What command should I run in a terminal to reproduce my Claude Desktop SSH connection? The error details don't show one.**

Build it from the connection's settings in Claude Desktop. Start with `ssh -v`, add `-i` followed by the **SSH key (optional)** value, add `-p` followed by the **SSH port** value, and end with the **SSH host** value:

```bash
ssh -v -i ~/.ssh/id_ed25519 -p 2222 devbox
```

Here the key is `~/.ssh/id_ed25519`, the port is `2222` and the host is `devbox`, so substitute your own values. Leave out `-i` when the key field is empty, and leave out `-p` when the port field is empty. On Windows, run the command in PowerShell, because Desktop doesn't use the `ssh` in Git Bash or WSL.